**Why Claude Code refuses a plugin whose npm source is a git repository or folder**

When a plugin install is rejected because its npm source turns out to be a folder or a git repository, the cause is a deliberate change made in Claude Code 2.1.286 on September 30, 2026. The same release restricted where plugin dependencies may come from: registry packages became the only origin that Claude Code would install them from.